Maintenance crews at a wind farm want a weekly turbine report. The developer's prototype pastes sensor readings into the prompt and then cuts the finished report out of the agent's chat reply, and both steps break whenever the data grows or the formatting shifts.

Claude Managed Agents (beta) handles both directions with files, through the Files API. Going in, the readings are uploaded and attached to the session as a `type: "file"` resource, which the agent finds read-only under `/mnt/session/uploads/`. Coming out, the agent writes its report to `/mnt/session/outputs/`; the Files API captures it automatically, and the application lists and downloads it afterwards. The agent needs the `write` tool or `bash` enabled to create that report.

The outbound half applies to Anthropic's cloud containers. A self-hosted sandbox has no `/mnt/session/outputs/`, so deliverables there are collected by the developer.